`thinking` blocks can come before `text` blocks in a Claude Fable 5.2 Messages API response, so `content[0].text` is not a dependable way to read the answer. Code should pick content blocks by their `type` instead. This Python line filters a response's content, held as a list of plain dictionaries named `content`:

```python
text_blocks = [block for block in content if block["type"] == "text"]
```

In a tool-use loop, each `thinking` block goes back to the Claude API unchanged along with the tool results. Empty `thinking` blocks are included in that rule.